Race directors upload finish-line spreadsheets to a marathon timing service, and Claude turns them into pace charts. The developer has one "expires after" constant for everything and cannot decide what number belongs in it.

One constant will not do, because Claude's code execution tool leaves data with two lifetimes. The tool runs in a server-side sandbox container, and all data processed there, including uploaded files, execution artifacts and outputs, is retained for up to 30 days. Files that code execution creates in the Files API follow another rule: they persist until you delete them.

For this service, the spreadsheet's copy in the container and any intermediate results fall under the 30-day limit. A finished chart in the Files API stays retrievable with `GET /v1/files/{file_id}/content`, or `client.files.download()` in the Python SDK, until the service deletes it.